A contract-drafting startup already handles OAuth failures for Linked billing, the Claude Platform feature for billing connections. Now it's adding login with a Claude account, and the backend lead asks whether the old error handler can be reused or must be rewritten.

Most of it carries over. The OAuth protocol errors shared with Linked billing also apply to signing in with Claude (a Beta Service that can change), apart from those about billing. Certain cases of five errors need sign-in branches:

- `access_denied`: the person declined or can't approve.
- `invalid_scope`: the scope isn't allowed for the app, or a refresh asked for an unapproved one.
- `invalid_grant` on a refresh: sign the person in again.
- `invalid_client` on a refresh: **Offline access** might be off.
- `unauthorized_client`: **Offline access** was turned off before a code exchange, or a public client revoked without using `token`. Other code-exchange causes go to the Anthropic account team.